Preparing a quarterly report, an archivist asks Claude how many documents are in a SharePoint folder of meeting minutes. Claude's number does not match what she sees when she opens the folder herself.

This can happen with the Microsoft 365 connector in Claude Desktop (Claude for Government), for OneDrive folders as well as SharePoint ones. A wrong file count means that Claude estimated the number or took it from a search, and search results can include files outside the folder.

The fix is a more specific request. The archivist asks Claude to open the folder and list every file as a numbered list, without using search results:

```
Open the Meeting Minutes folder and list every file in it
as a numbered list. Do not use search results.
```